Seeing which members used which connectors takes a per-member breakdown, which a Claude Enterprise organization requests by adding `group_by[]=user_id` to `GET /v1/organizations/analytics/connectors` (Get Connector Usage). Each row then identifies its member with a tagged identifier such as `user_...`, returned in the `user_id` field. Without that grouping, the rows in the response do not include the field.